**Q: I cut off a slow call to my "create invoice" custom tool, and then the agent called it again. Is that expected?**

Yes. In a Claude Managed Agents session with async tools (beta, header `managed-agents-2026-04-01`), the agent might call a tool again after your client ends a call. Your code needs to make a repeated call safe, so that a second "create invoice" request for the same order doesn't produce a duplicate.

You were right to cut the call off. Your client should set its own time limit for each call that your code answers. The two habits belong together: a time limit means calls sometimes end early, and a call that ended early may be followed by another call to the same tool.